Amara writes help articles for a bicycle repair shop. One section on when to replace a chain takes four paragraphs to reach its point, and customers keep phoning to ask what it means. She wants the answer easier to find, but she does not want to lose the cases where the usual advice fails.

In the Automations.app AEO & AI Overview Optimizer plugin, the `aio-answer-first-rewrite` skill fits this job. It rewrites a limited, supplied page section so that readers can understand four things: the direct answer, the evidence, the exceptions and the next steps. Two limits come with it. The rewrite is meant not to sacrifice nuance, and it makes no AI-only ranking promises. Since the skill works on a limited section that is supplied to it, Amara provides just the chain-replacement passage, not her whole site.